A common pattern in Claude Code goes like this: a problem comes up, someone adds a rule, another problem comes up, another rule goes in, and eventually Claude starts ignoring parts of one giant instruction file. This is not a bug in Claude. It follows from how CLAUDE.md, the file that holds those rules, operates. Nothing enforces its contents, and every added line takes a share of Claude's attention away from the rest. Trimming CLAUDE.md raises how much of it Claude actually obeys.